The risk assessment matrix in the risk-assessment skill of Anthropic's Operations plugin is a 3×3 grid. Its rows are likelihood (High, Medium, Low) and its columns are impact (Low, Medium, High). The cell where a risk's likelihood and impact meet gives its risk level, which is Critical, High, Medium or Low. Just one of the nine cells reads Critical: the one for high likelihood and high impact.